**Questions from a new teammate about the Console session viewer for Claude Managed Agents**

*Do I have to write a stream parser to see what a session did?*
No. The Console has a session viewer for inspecting and debugging sessions without code. Open the sidebar, choose **Managed Agents**, then **Sessions**.

*Can everyone on the team open it?*
Only Developers and Admins have access.

*How do I find my session among all the others?*
The session list shows each session's ID, name, status, agent, tokens in and out, and cost. Filter it by status or by created, or search for an ID that you already have.

*My session runs several agents. Can I tell their activity apart?*
Yes. In a multiagent session the timeline minimap draws one lane for each thread.

*Someone told me to "check the Inspector." Where is it?*
The Inspector is a side panel that the `d` key shows and hides. It has five tabs: Session, Events, Tools, Resources and Threads.

*Where do I confirm that my files and skills were attached?*
Use the Resources tab. It lists mounted files, repos, and memory stores together with the memory changes made in this session. It also shows the files in `/mnt/session/outputs` and the skills under `/workspace/skills`.

*How do I point a colleague at one exact event?*
Add `?event={event_id}` to the session's Console URL, substituting the event's ID. The result is a deep link to that event, and it is worth including in error reports.